A media archivist at a university has a tedious weekly chore: logging in, finding the recorded lectures that sit in Zoom's cloud, and copying them by hand into the department's own storage bucket. She wants the copying to happen on its own.

The Recording Download Pipeline use case addresses this. It belongs to the general skill of the partner-built Zoom plugin, kept in the GitHub repository anthropics/knowledge-work-plugins, and it describes automatically downloading Zoom Meeting cloud recordings into storage you control, such as S3, GCS, Azure Blob or others. Two mechanisms do the work: webhooks tell your server that a recording is ready, and the Zoom REST API fetches the files. The plugin names three reasons to build it: compliance, cost management, and integration with existing media workflows. The archivist's case falls under the last of these.